**Letting Claude wait when no other work remains**

With async tools on the Messages API, an app tells Claude that a tool is still running and provides the result later, while Claude (Opus 4.8 and newer models) can move on to other tasks. At some point Claude may have nothing left to do until that result comes. To give it a way to wait in that situation, Anthropic directs developers to include one more entry in the `tools` list, namely this tool:

```
wait_20261101
```